Speed and judgment are what a founder must put first while building a minimum viable product (MVP), and four problems test them. AI-driven building can pile up agentic technical debt, early numbers can suggest false product-market fit, nearly free features invite zero-friction scope creep, and a founder who has not learned security fundamentals is "insecure by inexperience." Anthropic's Founder's Playbook, a guide to building an AI-native startup, names these four as the challenges of the MVP stage.